Learners who set aside 30 minutes can complete the seventh lesson of "AI Fluency for Creative Work" on Claude Academy. That lesson contains a 7-minute video in which the five typical shapes of a Delegation decision receive their names: No AI, Consultant, Tool Builder, Co-Creator and Medium. The lesson with this length and this video is called "AI roles as Delegation outcomes".